**Raw HTTP: where do thinking and effort go?**

*My language has no official Anthropic SDK, so I build requests by hand. Is effort a header, or nested under `thinking`? I'm calling Claude Opus 5.6.*

Neither. `thinking` and `output_config` are separate top-level fields of the JSON body, and `effort` sits inside `output_config`. POST the body to `https://api.anthropic.com/v1/messages` with three headers: `Content-Type: application/json`, `x-api-key` and `anthropic-version: 2026-10-21`. Here is an adaptive-thinking request in curl that you can port:

```bash
curl https://api.anthropic.com/v1/messages \
  -H "Content-Type: application/json" \
  -H "x-api-key: $ANTHROPIC_API_KEY" \
  -H "anthropic-version: 2026-10-21" \
  -d '{
    "model": "claude-opus-5-6",
    "max_tokens": 16000,
    "thinking": {"type": "adaptive", "display": "summarized"},
    "output_config": {"effort": "high"},
    "messages": [{"role": "user", "content": "What is 318 * 76?"}]
  }'
```

Without `output_config`, Claude Opus 5.6 uses effort `medium`.